A batch job with disappointing cache savings on Claude's Message Batches API can be checked with three questions. Do the requests overlap as much as they could in the content being cached? Is traffic continuous enough that entries don't lapse at the end of their 5-minute lifetime? Does each request in the batch carry caching markers that are exactly alike? Those markers are `cache_control` blocks, and making them identical across the batch is one of the ways to maximize best-effort prompt cache hits.